A doctoral student in soil ecology is drafting a literature review and does much of her thinking in conversation with Claude. She would like a way to reach academic research and publications from Claude, and she wonders whether a ready-made add-on exists for that.

The Claude marketplace lists a plugin called Wiley Scholar Gateway. Its listing describes it as the "Scholar Gateway MCP server by Wiley for accessing academic research and publications." By that description it is an MCP server, it comes from Wiley, and its stated purpose matches what she is looking for: access to scholarly research and published work.

To get it, she goes to the plugin's page at https://claude.com/marketplace/plugins/wiley-scholar-gateway and selects "Add to Claude," which opens in a new tab.